**Course walkthrough: Claude Academy's "AI capabilities and limitations"**

Plan for roughly 3.5 hours and a single quiz. The goal is an accurate picture of what large language models can and cannot do, taking in next-token prediction, knowledge, working memory, steerability and context limits. Six sections carry the material, and a short explanation in each is paired with a hands-on exercise, so that learners feel where the edges are.

| Order | Section | Lessons |
|---|---|---|
| 1 | Getting started | 3 |
| 2 | Next Token Prediction | 2 |
| 3 | Knowledge | 2 |
| 4 | Working Memory | 2 |
| 5 | Steerability | 2 |
| 6 | Putting it all together and next steps | 3 |

"Getting started" lays the foundation. It narrows the broad word "AI" to large language models, the kind of system that learners will actually work with, and one of the course's objectives is to tell generative AI apart from classification and prediction AI. The opening lessons also explain how a raw text predictor becomes a helpful assistant through two stages of training, pretraining followed by fine-tuning. By the end of the course, learners should recognize four behavioral fingerprints of that training: sycophancy, verbosity, over-caution and loose confidence calibration.

The four middle sections have two lessons apiece and take one property each. They move from how answers are generated, to what the model knows, to what it can attend to, to how far instructions control it. The last three lessons bring the properties together and close with a diagnostic for unexpected output.